**Where does the system prompt go for a Managed Agent in TypeScript?**

It goes on the agent object. With Claude Managed Agents in the TypeScript SDK (`@anthropic-ai/sdk`, beta namespace), you pass it as the `system` field of `client.beta.agents.create`, next to `name`, `model` and `tools`:

```typescript
const agent = await client.beta.agents.create({
  name: "Code Reviewer",
  model: "claude-opus-5-6",
  system: "You are a senior code reviewer.",
  tools: [
    {
      type: "agent_toolset_20260401",
      default_config: { enabled: true, permission_policy: { type: "auto" } },
      configs: [
        { name: "web_fetch", enabled: false },
        { name: "web_search", enabled: false },
      ],
    },
  ],
});
```

An agent is a persistent, versioned configuration, so create it once during setup and store `agent.id`. Each session, meaning one run of the agent, then refers to that stored ID. A session can override `system` for itself alone through the `agent_with_overrides` form of its `agent` field.